# Troubleshooting Claude Desktop third-party deployments after the September 2026 updates

The entries below concern third-party (3P) deployments, where an organization's configuration selects the inference provider.

**A custom connector that used to validate now fails.**
Compare the issuer declared in the OAuth authorization server's metadata with the URL of that metadata. v2.7032.0 (2026-09-22) removed a temporary vendor-specific exception, so a mismatch between the two fails validation again.

**The firewall logs show telemetry going to `claude.ai`.**
v2.7032.0 rerouted performance timing telemetry, which counts as essential telemetry, to `claude.ai` first rather than directly to Datadog. Most configurations had that host on the network requirements list already, under auto-updates or nonessential telemetry. A configuration that combines `disableNonessentialTelemetry` with `updateViaUpdatesHost` or `disableAutoUpdates` now finds it under essential telemetry. Datadog's intake hosts remain on the list because they are the fallback route.

**A Foundry user saw an approval prompt, declined, and the app closed.**
That is the behavior v2.2553.0 (2026-09-17) introduced for `inferenceFoundryResource`, the Azure AI Foundry resource name. It happens when the user configured the bootstrap URL personally, in Settings or a local configuration file. The value needs approval before it takes effect, and the prompt appears once after updating. Delivery through device management avoids it, as does a bootstrap URL that device management set or that `trustBootstrapDelivery: true` covers.

**The keep-awake switches have disappeared.**
Look for `keepAwakeEnabled: false`, a key added in v2.7032.0. It hides those switches in Settings, on the Scheduled page and in the Code tab, and Claude never keeps the computer awake. It does not turn scheduled tasks off.